Remote sessions do not outlive their project when that project belongs to Claude's new projects experience and is deleted by API. They are removed in the same deletion, which can affect chats still continuing in them. For that reason, run your export of everything that has to be kept ahead of the deletion. The interface involved is the Claude Platform Compliance API, which became able to delete these projects and their files on December 11, 2026.